Fewer needless permission requests from a Claude Fable 5.2 agent come from specifics, and broad encouragement is too vague to get there. A developer whose agent keeps pausing should write down each routine step that the model is allowed to carry out alone and put that list in the prompt, so that the steps needing no approval are named. Anything risky or impossible to undo is a separate matter, and the developer keeps their own confirmation step in place for those actions.